Adopting a message thread on the Claude API can rule out another lever the workload depends on. The thread lets later calls upload only new messages; context editing clears older content and compaction summarizes it, and all three target long conversations. Where the thread excludes the needed lever, measure the two as alternatives. In a search across several levers, treat them as alternative combinations.